**`Vertex`, `GoogleCloud`, `Bedrock`, `Aws` and `Foundry` namespaces in the Anthropic PHP SDK**

Five namespaces under `Anthropic\` hold the platform clients of the Anthropic PHP SDK, six classes in all:

- `Anthropic\Vertex\Client`: Claude Models on Google Cloud (Google managed)
- `Anthropic\GoogleCloud\Client`: Claude Models on Google Cloud (Anthropic managed), in beta
- `Anthropic\Bedrock\MantleClient`: Amazon Bedrock (`bedrock-mantle`)
- `Anthropic\Bedrock\Client`: Amazon Bedrock (`bedrock-runtime`), for the `InvokeModel` API
- `Anthropic\Aws\Client`: Claude Platform on AWS, in beta
- `Anthropic\Foundry\Client`: Microsoft Foundry

Only the `Bedrock` namespace contains two of these classes. Every other namespace contributes one class, named `Client`.